A developer who reaches Claude through a cloud platform and also uses the Claude Console with it might expect subscription credits to apply there. They don't. No cloud platform is covered, and using the Console alongside one changes nothing. The monthly API credits included with Claude Max, Ultra, and Team plans are restricted to the Claude Platform itself.